An eval runner is the script or test harness that sends each input example through a Claude-powered app and records the result. Output quality is not the only thing it can capture. On every case it can also log side-channel metrics: output length in words or tokens, the number of tool calls, whether the model refused, whether the response hit `max_tokens`, format adherence when the output is structured, cost, and latency. These measurements sit beside the quality grade for the same case.